A QA lead named Farah assumed that if her team's model-checking script crashed, Claude Code would simply let a model change go through. Then a switch was blocked with `a PreModelSwitch hook failed before answering`.

The script is a PreModelSwitch hook, the kind that gives a verdict on each requested model switch. When a hook run ends with no verdict, Claude Code doesn't count that as approval. It blocks the switch and leaves the session on its current model. Two reasons describe this case: the one Farah saw, and `PreModelSwitch hooks were cancelled (the control stream closed) before answering`.

Neither wording says what went wrong, so the next step is diagnosis. Farah runs Claude Code in debug mode to see what failed:

```bash
claude --debug
```

Once she knows the cause, she tries the switch again.